**Q: Joins, subqueries, filtering after an aggregation: which part of the groundcover plugin for Claude handles queries like that?**

That work goes to `gcql-advanced`, one of the components included in the groundcover plugin for Claude. It composes non-simple gcQL, meaning queries beyond the basic kind, for groundcover's read-only public query tools. The plugin's listing in the Claude plugin marketplace names uses that include multi-pipe queries, grouped aggregations, multiple aggregations, math, joins or subqueries, and post-aggregation filters, so all three of your cases are covered. If you don't yet know which fields, values or metrics exist in your groundcover data, the plugin's other component, `discovery`, is the one meant for finding them before a precise read-only query is written.